**Piping a remote MCP tool result into jq**

Suppose a shell script needs the result of a `get_weather` tool, called with `city=Boston`, from a Model Context Protocol (MCP) server reachable over HTTP. One command performs the call, emits JSON, and hands it to jq:

```bash
npx @modelcontextprotocol/inspector --cli https://api.example.com/mcp --transport http --method tools/call --tool-name get_weather --tool-arg city=Boston --format json | jq .result
```

The server URL comes right after `--cli`, followed by `--transport http`. The program doing the work is the CLI client of the MCP Inspector, running the `tools/call` method with `--tool-name`, `--tool-arg` and `--format json`.